A platform engineer at a logistics company already runs a proxy service that every internal tool uses to reach its language model provider. The company is now adopting Claude Code, and she wonders whether she has to stand up a second system just for it.

She doesn't. Claude Code can be routed through an LLM gateway product that the organization already runs, as an alternative to Claude apps gateway. An LLM gateway sits between Claude Code and the model provider and forwards requests. Any gateway that exposes an API format Claude Code supports will work, so the format is the first thing to confirm. She deploys or configures the gateway following its own documentation, then completes the Claude Code side, where `ANTHROPIC_BASE_URL` points Claude Code at the gateway. Anthropic doesn't endorse, maintain, or audit third-party gateway products.